Spend controls are a feature of the Claude Team plan, included with Standard seats and therefore with Premium seats as well. They let an organization set spending caps. A cap can be set for the organization as a whole, and caps can also be set for individual users where that option is available.